Priya, who owns a small physical therapy practice, wonders whether an AI assistant could replace her accountant this year and submit her tax forms for her. The `tax-prep` skill in Anthropic's small-business plugin does neither. What it produces is prep material for a CPA, never tax advice, and it never files anything.

The skill tells Claude to open every deliverable with this exact line: "Prepared for review by your accountant — not tax advice." That applies whether Claude has prepared a quarterly estimated-payment breakdown, a 1099-NEC candidate list, or both. Producing the packet has no approval gate of its own, and the skill states the limit in the same place: "Nothing is filed, ever." Priya takes the finished materials to her accountant for review.